**Anthropic only ships the four Office/PDF Skills, as far as I know. Is there anything open source I can install?**

There's more than those four. Alongside the pre-built document Agent Skills (`pptx`, `xlsx`, `docx`, `pdf`), Anthropic publishes open-source Skills in its skills repository at https://github.com/anthropics/skills. One of them is the Claude API skill, which gives Claude up-to-date API reference material, SDK documentation, and best practices for eight programming languages. You can get it in two ways. Claude Code comes with it bundled, so Claude Code users already have it. It is also available to install from the skills repository.